Write operations on a Grafana instance from Claude Code are enabled by the Editor role, whereas the Viewer role provides read access. Whichever role is chosen, the setup needs Docker and a Grafana service account token. These are the stated requirements and role behaviors of Grafana (self-hosted), the Claude marketplace plugin that connects Claude Code to Grafana.